**Claude Tag settings audit: when to run one**

A Claude Tag settings audit uses the Claude Tag API (beta, Claude Enterprise only) to see which settings apply in each Slack channel, where each comes from, and where Bundles, the named sets of access, are attached. It fits three situations:

- You can't tell why Claude behaves as it does in one channel.
- You need to know where access to a sensitive system is attached.
- You must report how Claude is configured in every channel.